The inventory-planner skill in Anthropic's Small Business plugin tells Claude to put the last known price for each item on a purchase order and to say when that price dates from. According to the skill, a price from four months ago is fine to work with, but a price presented as current when it is not sets up a variance argument later, a dispute over the gap between the ordered and billed price. When no price is known, Claude leaves the field blank instead of guessing, and the vendor will price it.